**Who needs to add the sample prompts?**

Who builds the request decides whether Anthropic's sample prompt text applies. An application that writes its own system prompt and sends requests straight to the Claude API is the intended user. Someone working inside Claude Code can leave the snippets out, because that tool assembles its requests and prompts by itself. The snippets in question are the prompting patterns for Claude Opus 5.6, such as the text that asks the model for progress updates.